A business development manager is putting together a pitch and wants to know which of the firm's people have worked on similar matters. Firm AI Search, part of the Litera connector for Claude, is meant for finding that kind of experience. Powered by Litera Foundation, it answers plain-language questions about clients, matters, people, packets, and content across the firm. He can type his question in ordinary words in Claude, and the results come back in a table he can review. Firm AI Search requires the matching Litera Foundation product, so a firm licensed only for document comparison needs that product too. The results he sees are limited to what he, as the signed-in user, is authorized to see.